**Which account a Claude Academy enrollment counts toward**

A Claude Academy enrollment is listed by the Admin API when it belongs to a current member and counts toward your organization. The earlier of two events decides where it counts. If the member enrolled on Claude Academy first, it counts toward the organization or personal account they were signed in to then. If they brought the course over from Skilljar, the former course site, first, it counts toward the one they were signed in to when they first brought courses over. When any of those courses counts toward your organization, later Skilljar arrivals can too.